Status 409 comes back when the developer of a sailing-forecast app saves her second weather key. The first one, for testing, went in without trouble. Both were given the variable name `WEATHER_API_KEY`.

Claude Managed Agents stores secrets in vaults, and each active credential in a vault needs a unique key. For environment-variable credentials that key is `secret_name`; for MCP credentials it is `mcp_server_url`. A duplicate of either returns a 409.

The rule covers active credentials within one vault, which leaves three fixes. She can put the production key in a separate vault, archive the test credential to free the name, or choose a different name:

```json
{
  "display_name": "Weather key, production",
  "auth": {
    "type": "environment_variable",
    "secret_name": "WEATHER_API_KEY_PROD",
    "secret_value": "your-secret-here",
    "networking": {
      "type": "limited",
      "allowed_hosts": ["api.weather.example.com"]
    }
  }
}
```